**Can departments maintain their own dashboards in Base44?**

They can, according to the Claude Marketplace listing for Base44, which calls this use "self-service reporting." The idea is to give every department a dashboard that the department updates itself. Each team connects to its own data and builds views around the metrics it actually tracks. Finance and operations, for example, could each keep a dashboard built on their own numbers. This fits the general description of Base44 as an app-building platform, powered by Claude, on which teams build, ship and run internal apps with no developer required.